**Q: If I introduce an MCP server through a system message, does the connection info go in that message too?**

It does not; connection details stay in `mcp_servers`. What the message carries is the toolset. Send two beta headers, `inline-tools-2026-09-15` and `mcp-client-2026-09-15`, then append a `role: "system"` message with a `tool_addition` block whose `definition` is an `mcp_toolset`. That adds the MCP connector server's tools mid-conversation by value, while the `tools` array remains exactly as the first request sent it. The `mcp-client-2026-09-15` beta replaces `mcp-client-2025-11-20`, which it includes, and it is available on the Claude API and on Claude Models on Google Cloud (Anthropic managed).